`groupWebsite` is the field that the Common Room prospect skill has Claude filter on to find a company by domain in Common Room's Prospector. The query targets `ProspectorCompany`, the object type for companies not yet in Common Room, and uses the operator `eq` with the domain as its value, which gives an exact match. The skill warns against the alternative operator: according to it, `like` returns unrelated companies.